The closing note of the cold-start-interview skill, in the law-student plugin of Anthropic's claude-for-legal repository, ends with a claim about time: "Ten minutes of setup gets you a working profile. A month of use gets you one that reads like you wrote it yourself." The profile it refers to is the practice profile, the configuration file Claude writes after interviewing the student about classes, bar jurisdiction and learning style.